**One month of Claude cost per child organization, in Python**

To learn what each child organization under a parent spent in a month, query the beta Usage and Cost Analytics API with the parent's `read:analytics` key and split by organization. Because `ending_at` is exclusive, October 2026 ends at November 1. Each row identifies the child in `row.group.organization_id` and gives its cost, in cents, in `row.cost.amount`. The Anthropic Python SDK method is `client.beta.organization.analytics.cost.list`:

```python
client = anthropic.Anthropic()

october = client.beta.organization.analytics.cost.list(
    starting_at="2026-10-01T00:00:00Z",
    ending_at="2026-11-01T00:00:00Z",
    group_by=["organization_id"],
    limit=100,
)

for row in october:
    print(row.group.organization_id, row.cost.amount)
```